Worried that a tutoring agent might print its own credentials, a developer of a language-learning app started writing a filter for tool output. Self-hosted Claude Managed Agents covers part of this for agent identity tokens, the short-lived JWTs it signs for MCP calls.

Whether the MCP entry uses `auth` or `agent_token_header`, the server withholds the token from the model and from the worker that runs shell and file tools. When an MCP server echoes the token back, the answer shows `[agent token removed]` instead.

Two gaps remain. Only a simple echo, like one in a tool's error message, is caught. A token split into pieces or re-encoded in a tool result reaches the model and anyone able to read the session's events, including the worker. Vault secrets get no such removal from tool results, even when echoed plainly.